Marisol, a backend developer at a furniture retailer, asks Claude to invent sample inputs for her prompt template. The response mixes Claude's reasoning about the data with the data itself, and she copies the reasoning out by hand so that she can edit it.

The Claude Cookbook recipe "Generate synthetic test data for your prompt template" (published August 16, 2024) automates this step. The recipe uses the Python `anthropic` SDK with `claude-sonnet-5-5`, which writes its reasoning inside `<planning>` tags. With the response text in `result`, a regular expression captures the plan, and the code wraps the stripped text in tags again:

```python
import re

planning_match = re.search(r"<planning>(.*?)</planning>", result, re.DOTALL)
if planning_match and not planning_text:
    planning_text = "<planning>\n" + planning_match.group(1).strip() + "\n</planning>"
```

`re.DOTALL` lets the match span several lines. Marisol now has the plan in `planning_text`, ready to edit and send back to Claude.